# Questions and answers: reading the results of a statistics check from Claude

These questions come up after Claude in Claude.ai has rerun a paper's analyses on its raw data and produced an Excel workbook documenting the checks.

**What does the summary look like?**
In Claude Academy's example, Claude first gave the number of claims it had checked, 31, and then sorted them into three groups: 22 verified correctly, 3 with minor discrepancies and 6 requiring attention. It went on to describe the critical issues one at a time and explained why each mattered.

**Should I treat every flagged item as an error?**
Use your knowledge of the field to decide. A flag may mark a true mistake, or it may reflect a misunderstanding of field-specific practice. For that reason, your first verifications should be on papers in your own area of expertise.

**What if Claude says everything checks out?**
Domain knowledge matters here too. It lets you assess whether Claude tested the right assumptions before you accept the clean result.

**Is the workbook preview in the chat enough to review the work?**
The preview conveys structure. Download and open the file itself to reach the working formulas, conditional formatting that highlights issues, dropdown filters and detailed calculation notes. Going through them shows how the verification works and teaches techniques you can reuse on other papers.

**How does this help with papers that offer no raw data?**
Claude can explain which warning signs merit a closer look when recalculation isn't possible. Examples are methodological inconsistencies, suspiciously round numbers, and statistical choices that don't match the design of the study.